# Counting messages, users and conversations per chat project

How many messages did a chat project see, how many different people used it, and across how many conversations? For organizations on a Claude Enterprise plan, the Claude API answers with `message_count`, `distinct_user_count` and `distinct_conversation_count`; the last can be null on aggregated rows when no distinct count is computable. The same row says which project it covers through `project_id` and `project_name`. Such rows fill the `data` array of Get Chat Project Usage (`GET /v1/organizations/analytics/apps/chat/projects`), called with a `read:analytics` key.